The owner of a small online bakery is browsing Claude's plugin marketplace for help with his site statistics and wants some assurance about who is behind what he installs. GA4 Skills by Automations.app, a set of skills for Google Analytics 4 (GA4), appears in two categories, Data and Websites, so he can find it under either. Its developer tier is shown as Verified. The listing explains the label: "Verified plugins come from developers whose identity Anthropic has verified." For the baker, this means that Anthropic has confirmed the identity of the developer, Automations.app. The label concerns who the developer is. Separately, the listing says the skills are independent and not created or endorsed by Google.